**Q: Our chat backend tidies up history between calls, rewording old user messages and so on. We also pass the model's thinking blocks back each turn. Is that okay with Claude Haiku 5.5?**

That combination breaks. On Claude Haiku 5.5, altering earlier turns of a conversation invalidates the thinking blocks, the `thinking` content blocks the model produced in previous responses. This is a breaking change from Claude Haiku 4.5. As long as you send those blocks back through the Claude API, the conversation must be append-only: add each new turn at the end and leave everything before it as it was. Your rewording step changes earlier turns, so drop it for conversations that return thinking blocks.